**Q: What is actually in a usage export from Claude for Government, and what is it meant for?**

Usage exports from Claude for Government contain metering data only. Anthropic's stated reason is that agencies can then answer ATO (authorization to operate) and IG (inspector general) requests without moving sensitive material. Beyond the exports, security teams and authorizing officials get documentation that supports the agency ATO process, along with tamper-evident audit logs. Anthropic described these governance capabilities on July 7, 2026, when it announced the public beta of Claude Code and Claude Cowork in Claude for Government Desktop.